**Rough work first, clean answer second**

People solving a problem with many steps often jot down intermediate work somewhere other than the final page. Supported Claude models, Claude Opus 5.6 among them, can do the equivalent: they reason through the request first, hold that reasoning apart from the reply, and decide per request how much of it is warranted. Agent work, analysis and debugging benefit most, because each involves several steps. On Claude Platform this feature is called thinking.